No IDs need copying by hand when the agent and environment were synced from files with `ant apply`. The lock file `claude-lock.json` records them, keyed by each file's path in the form the plan prints, so `jq` can fetch one:

```sh
ENV_ID=$(jq -r '.resources["./environments/cloud.yaml"].id' claude-lock.json)
```

That value goes to `--environment-id`, the agent's ID goes to `--agent`, and a label goes to `--title`. The `ant` CLI command that takes these and starts the Claude Managed Agents session is `ant beta:sessions create`, with `--transform id -r` leaving only the session ID for a shell variable.